Developers who prefer not to have Claude guide the setup can work through it themselves. They authenticate with `ant auth login` or `export ANTHROPIC_API_KEY`, then create the agent and environment with `ant apply agents environments`. Next comes `cp .env.example .env`, followed by the local dev checklist in `skill.md`, which covers the Slack and webhook halves. The last command is `bun run dev`. These steps form the manual setup of Slack × Claude Managed Agents, the quickstart in `managed-agents/slack` of anthropics/claude-quickstarts.